**Resource and prompt functions in an MCP server**

A resource or a prompt on an MCP server is backed by a function that the developer writes in the server's code. For a resource, the function returns the data; for a prompt, it returns the saved message. Take a company that offers each event agenda as a resource. The agenda's function returns the agenda's current text, which means a staff member who attaches it gets the latest session times for that event.